Greenhouse growers use an advice app with a settings menu for choosing the model. Season-long chats get summarized, and the developer wants the menu to offer only models where reasoning in the newest replies can survive that step.

This is compaction with preserved thinking on the Claude API, a beta feature using the header `compact-2026-09-04`. The API replaces older messages with a summary block, and thinking blocks in the turns kept after it can stay valid. The supported model IDs are:

```text
claude-fable-5-2
claude-mythos-5-2
claude-fable-5-1
claude-mythos-5-1
claude-opus-5-6
claude-opus-5-5
claude-sonnet-5-6
claude-sonnet-5-5
claude-haiku-5-5
```

The menu can be drawn from these nine. The model is only one condition. The kept turns must also follow the summarized messages directly and unchanged, and `system` and `tools` must stay the same.